Twenty turns into a tutoring session, a language-learning app moves a student into exam practice, and from then on Claude should stop giving hints. The developer wants the new rule to begin at that point and wants the earlier turns to stay cached.

A mid-conversation system message in the Claude Messages API fits. On models that support it, he adds a message with `"role": "system"` directly after a user turn:

```python
messages = [
    {"role": "user", "content": "Hello, Claude"},
    {"role": "assistant", "content": "Hello!"},
    {"role": "user", "content": "I'm ready for exam practice."},
    {"role": "system", "content": "Give no hints from now on."},
]
```

He keeps that message in place in all later requests. It carries as much authority as the top-level `system` field, and adding it leaves the prompt cache valid for everything that precedes it.